**Why a member lost bypass-permissions mode after a restart**

A Claude for Government member on Claude Desktop 1.46388.1 or later may have been asked to restart and then found bypass-permissions mode unavailable. An admin restores access by going to Config > Integrations and switching one setting from its default, **Blocked**, to **Allowed**. That setting is **Bypass-permissions mode**. Before release 2026.11.10.1, it reached only organizations with a **Claude Code** section on their Config page; that release extended it to all organizations and marked the change as breaking.